A missing Fusion connection does not halt the Claude for Manufacturing quoting chain at its design step: it falls back to hand-entered features or no design at all, labelled as such. With Fusion available, an internal estimating model is built from a drawing (path C2), a prior part's model saved as new and never overwritten (B), text specs for a rough-order-of-magnitude estimate (ROM) only (A), or an unverified STEP file (C1). Every CAD step is bracketed by an integrity check. This is step 7 of `rfq-to-quote`.